**My manager asked me to get our choices approved before I make a Claude API key. Which decisions will the form actually ask for?**

Bring four answers. The **Create key** dialog in the Claude Console needs a name for the Developer API key (the secret your code uses to call Claude) and three settings:

- **Expires** is how long the key lasts. Settle this one carefully, because it can't be changed later.
- **Linked account** is who the key acts as: you, a service account (only organization admins can pick one), or **Not linked**, a legacy workspace key that new integrations shouldn't use.
- **Scope** is the workspace the key works in. If you choose **Organization** for several workspaces, each Claude API request must name one in the `anthropic-workspace-id` header.